**For making a Claude app cheaper while the eval score holds, I'd swap to a smaller model first. Is there a better sequence?**

There is a set order, and the model comes third. When cost reduction is the goal of an eval hillclimb, `/claude-api hillclimb` searches the levers like this:

1. caching health
2. prompt audit
3. a model × effort staircase walk
4. a prompt climb on the frozen model
5. a down-left re-probe
6. a registered joint confirm

So caching and the prompt get checked before model and `effort` combinations are explored. This cost-focused loop also uses pre-registered adoption gates and cost-specific stopping rules.

The order applies when lower cost is the objective itself. A spending ceiling on a loop that is chasing quality is a different thing and does not call for it.